**Color code for financial models in Anthropic's xlsx skill**

The xlsx skill's color code applies to financial models unless the user says otherwise or the existing file already does something else:

- Blue text (`0,0,255`): hardcoded inputs and scenario levers
- Black text: formulas
- Green text (`0,128,0`): links to another sheet
- Red text (`255,0,0`): links to another file
- Yellow fill (`255,255,0`): key assumptions and cells the user should fill in